**Q: How do I learn to test whether my Claude prompts actually work? I'm on Vertex AI.**

Testing prompts is the subject of "Prompt evaluation", the second module of the Claude Academy course "Claude with Google Cloud's Vertex AI". An evaluation is often shortened to "eval", and the lessons use that term. After an introductory lesson, the module walks through a typical eval workflow, then generating test datasets, then running the eval. Two separate lessons handle grading: one on model-based grading and one on code-based grading. A quiz on prompt evaluation ends the module. In this course, prompt evaluation comes before the module on prompt engineering techniques.